A maintenance lead tracks work orders in Limble and says so during setup. She half expects the conversation to veer into a long detour about building an integration.

Limble has no supported connector in the Claude for Manufacturing plugin, whose four are Microsoft 365, Oracle NetSuite, Infor M3 and Autodesk Fusion. For any other system, the `onboarding` skill has Claude accept the name as given, say what happens next, and add nothing more. Its example wording is:

> "No supported connector for Limble. I'll run your maintenance data on exports for now and look at connector options at the end of setup."

At this point Claude is to run no search, give no setup steps and make no mention of `custom-connector`. Connector options are dealt with once, in Step 12, for every system at the same time.